Before each release, a team lead runs an internal tool built on the Claude Agent SDK. It has several specialist helpers defined, and today she knows exactly which one she wants looking at the login code. She doesn't want to leave the choice to automatic matching.

Those helpers are subagents, separate agent instances that the main agent spawns for focused subtasks. By default, Claude decides when to invoke one from the task and each subagent's `description`. To ask for a specific subagent, mention it by name in the prompt:

```text
"Use the code-reviewer agent to check the authentication module"
```

Here `code-reviewer` is the name under which the subagent was defined in the `agents` option of `query()`. The approach is the same in the Python and TypeScript SDKs, since the request is ordinary prompt text.